**Q: Column alignment and table width in Pitch Agent decks: what's the convention?**

According to the table structure guidelines in `formatting-standards.md`, a reference of the Pitch Agent's pitch-deck skill in Anthropic's anthropics/financial-services repository, alignment depends on what the column holds. Text columns are left-aligned, both the header and the content. Numeric columns may be either center-aligned or right-aligned. In each case the header should align with the content of its column. As for width, a table should fill the designated section width on the slide, and tables floating in white space are to be avoided.